**What goes inside `List.of(...)` for a multi-repo session?**

Elements of the Java list that holds several GitHub repositories for one Claude Managed Agents session (beta) are session resources, not bare repository descriptions. Each `BetaManagedAgentsGitHubRepositoryResourceParams` is first converted, and the converted values are what `List.of(...)` collects. The conversion is done by the factory method `SessionCreateParams.Resource.ofGitHubRepository(...)`.

```java
import java.util.List;

var resources = List.of(
    SessionCreateParams.Resource.ofGitHubRepository(BetaManagedAgentsGitHubRepositoryResourceParams.builder()
        .url("https://github.com/org/frontend")
        .mountPath("/workspace/frontend")
        .authorizationToken("ghp_your_github_token")
        .build()),
    SessionCreateParams.Resource.ofGitHubRepository(BetaManagedAgentsGitHubRepositoryResourceParams.builder()
        .url("https://github.com/org/backend")
        .mountPath("/workspace/backend")
        .authorizationToken("ghp_your_github_token")
        .build()));
```